**I'm hitting permission problems pulling Zoom meeting summaries from a regular user account. Could it be that the endpoint expects an admin?**

That fits what the Zoom plugin's AI Companion Integration guide, in Anthropic's knowledge-work-plugins repository, warns about. It says an admin role is required for Zoom's meeting summary endpoint, `GET /v2/meetings/{meetingUUID}/meeting_summary`, and that standard users may not have access. The fix it suggests is to make the app admin-managed, which it says resolves permission issues. The same guide lists a Server-to-Server OAuth app with admin scopes among the endpoint's prerequisites, so check that your app has those scopes as well.